**Q: I fixed our advisor pairing mid-conversation after moving the executor to Claude Fable 5.2, and now I get a different 400. What did I miss?**

The new value was right and the timing was wrong. Once the executor (the model running the request) is Claude Fable 5.2, the `model` in the beta advisor tool's definition has to be `claude-fable-5-2` or `claude-mythos-5-2`. That definition lives in `tools`, though, so changing it is an edit to `tools`. Claude Fable 5.2 runs a prefix check on each request to catch mid-conversation edits, and a request that sends earlier thinking blocks back after your change fails it with a 400 error. Make the change in new conversations. The exception is `prefix_mismatch_behavior` set to `"drop_block"`, a stopgap that drops the affected blocks and needs the `thinking-binding-controls-2026-08-01` beta header.